While drafting a helper for his university lab's Claude Code plugin, Kenji has long notes on the situations where it should step in. He cannot tell whether they belong at the top of the file or further down.

The implementation workflow of the plugin-dev toolkit's agent-development skill splits them. The agent's `description` field names 2-4 trigger scenarios in prose, and a "When to invoke" section in the agent body details them. The description is loaded into context whenever the agent is registered, so the harness can decide when to dispatch it.

```markdown
---
name: simple-agent
description: Use this agent when [condition]. Typical triggers include [trigger 1] and [trigger 2]. See "When to invoke" in the agent body.
model: inherit
color: blue
---

You are an agent that [does X].

## When to invoke

- **[Scenario A].** [Description.]
- **[Scenario B].** [Description.]
```

Kenji's long notes become the bullets under that heading.